Release, role and model access make up a short checklist for operators of self-hosted Claude Managed Agents. Does the installed release contain the session review feature, or is an upgrade needed? Do you hold the `admin` role in the console? Is `claude-haiku-5-5` (Claude Haiku 5.5) callable at the inference provider with the credential that the server uses? All three conditions need to be met before you turn on that review feature, which is called risk detection.